**The simplest route to redundancy looked like repeating exactly what worked the first time: same Helm chart, fresh setup token, different cluster. Our first cluster for this Claude Enterprise MCP tunnel used a setup token too. Anything I'm overlooking?**

The certificate authority (CA) limit. Each install of the tunnel stack that uses a setup token adds a CA, and a Claude Enterprise MCP tunnel holds at most two. Your first cluster accounts for one CA and the second would account for the other, which leaves no room when you need to replace a CA.

Share your own CA between the clusters to avoid that. Keep the connect tokens separate, though: each install should have its own. The Helm setup marks each step that differs for another install of an existing tunnel, so follow those marks.